**Q: A teammate wrote a `chat(messages, system=None)` wrapper around the Claude API in Python. How do I call it each way?**

Pass only the messages when you want no system prompt, and add the `system` keyword when you want one. A system prompt is a plain string that guides how Claude responds.

```python
# Without system prompt
answer = chat(messages)

# With system prompt
system = """
You are a patient math tutor.
Do not directly answer a student's questions.
Guide them to a solution step by step.
"""
answer = chat(messages, system=system)
```

The first call is safe as long as the wrapper adds `system` to its `client.messages.create` request conditionally, with `if system: params["system"] = system`. That check is needed because the Claude API doesn't accept `system=None`.